After an automatic raise ends, a Claude Enterprise member's spend limit goes one of two ways. If a per-user limit existed before, that earlier amount comes back, reported as type `amount` with the figure in `amount`. If none existed for the period, the raised limit is removed and any inherited limit takes effect again:

```json
{"reverts_to": {"type": "inherited"}}
```

The Claude API's List Effective Spend Limits, unavailable to Claude Console organizations, reports this outcome in `reverts_to` within `auto_raise`.